**Q: Where's the button to save my Dispatch stuff?**

It's in Claude Desktop's settings. To save data from Dispatch, the retired Claude Cowork beta feature:

1. Open Claude Desktop on the computer you used with Dispatch, and sign in to the same Claude account.
2. Go to Settings > Desktop app and look for the "Dispatch is going away" card.
3. Click "Copy to project" or "Download files."

The two options remain in Settings > Desktop app for at least 30 days after your retirement notice appears. "Copy to project" is for Pro, Max, and Ultra plans. Team, Enterprise, and Free plans, and accounts with zero data retention or other compliance restrictions, get only "Download files." Organizations with the HIPAA configuration applied can't use either.